Referral traffic is a typical metric for three earned marketing channels: it appears beside coverage and share of voice for PR/media, beside backlinks for guest content, and beside mentions and engagement for community. Influencer and partner work is tracked instead by referral conversions, along with reach and engagement, while reviews and ratings are followed through review volume, rating and conversion lift. These metric sets are listed in the Channel Selection Guide of campaign-plan, a skill in Anthropic's marketing plugin.